OpenRush, the Claude marketplace plugin for SEO and competitor analysis, lists three monitor tools: `create_monitor`, `list_monitors` and `get_monitor_history`. Its tool list also contains `log_change`, `export_dataset` and `describe_capabilities`. Together these six account for a quarter of the 24 tools named on the plugin's page, alongside others such as `research_keywords` and `audit_site`.